Apps such as Claude Code have to sign in again once the OAuth tokens issued to a member for an organization are ended. On the Claude platform, `POST /v1/organizations/users/{user_id}/sign_out` ends those tokens for the organization in question. That request is Sign Out User, one of the endpoints in the beta organization Users API.